**Cache diagnostics, client-executed tools and a new thinking type in TypeScript**

Tools that the client executes got their own type in the Anthropic TypeScript SDK on 2026-09-28, when release 0.129.0 added `ClientToolUnion`. The set of thinking types grew in that release as well, with `between_tools`. Cache diagnostics became generally available at the same time and appeared on both the `Message` type and the `MessageCreateParams` type, in each case as `diagnostics`.